**The `messages` parameter**

`messages` is the parameter of the Claude API's `messages.create` call that carries the conversation. It is a list of objects, and each object has a `role` and a `content`. The role is either `user` or `assistant`, and the content holds what that side says. The list is structured much like a conversation with Claude anywhere else. A single user message passed through the Anthropic TypeScript SDK looks like this:

```typescript
messages: [{
  role: "user",
  content: "Hello, Claude",
}],
```